**New to this. My shell has AWS_ACCESS_KEY_ID, AWS_SECRET_ACCESS_KEY and AWS_SESSION_TOKEN. The first two go into curl's --user option, but where does the third go when I create an external key on Claude Platform on AWS?**

The session token travels in its own header, `x-amz-security-token`. Anthropic's example for the beta Create External Key endpoint, which creates your organization's CMEK config for a KMS key, uses all three values. The access key ID and secret access key sign the request with AWS Signature Version 4, and the token is sent alongside them:

```bash
--aws-sigv4 "aws:amz:$AWS_REGION:aws-external-anthropic" \
--user "$AWS_ACCESS_KEY_ID:$AWS_SECRET_ACCESS_KEY" \
-H "x-amz-security-token: $AWS_SESSION_TOKEN"
```

Add these lines to a POST aimed at `https://aws-external-anthropic.$AWS_REGION.api.aws/v1/organizations/external_keys`.